Before a surprising finding moves an investment position, find out whether a filing states it or whether it was reasoned from separate disclosures. A likely extra safety study, with an estimated cost and delay, can appear in a memo even though neither filing says so outright; Claude built it by cross-referencing two documents. A follow-up such as "Quote both passages, then walk through the inference step by step so I can check it against the filings" makes Claude show its work. The last step is manual: read the cited pages and check that they match the memo.